**Q: The auto mode update worked on our test runner, and we're rolling it out to the rest. What if it breaks sessions? Can we back out?**

For a limited time. Update your other Claude Code self-hosted runners the same way as the test runner, and have sessions push their work before you restart them.

If sessions break, have them push their work, undo the auto mode changes, and restart the runner when it's idle. This rollback works only until February 16, 2027, the date by which runners should be updated as auto mode's checks move from Claude Code to the server. On-demand runners shouldn't be restarted; start a new session on a newly started runner instead. Self-hosted environments are in public beta on Team and Enterprise plans.